**I reran last month's spend report by project tag and the numbers moved. When does a month lock?**

It doesn't lock on any set day. The Usage and Cost Analytics API (beta, header `analytics-usage-cost-2026-08-24`) has no fixed date that marks a month as final, so changes to a past month's rows in a report by project or project tag are expected. Usage and cost can be updated later under the API's data freshness rules.

Two signals can look like proof of completeness, but neither one is. The rows may add up to the total, and the response's `data_refreshed_at` timestamp may fall after the month's last day, yet that month can still be incomplete.